Tomás owns a food truck and has linked only his Square account to Claude. He wonders whether a business overview is worth requesting with so little hooked up, and whether he'll be sent hunting for figures.

The business-pulse skill, part of Anthropic's small-business plugin, addresses both worries. It tells Claude to try every available connector, meaning each link to an outside tool, and to scope the report to whatever is connected. One connector gives a partial pulse, and the full stack gives the full picture. For Tomás, that means a partial snapshot built from Square.

The skill also puts the data gathering on Claude: "Do the work — don't ask the user to help find the data." With a tool connected, Claude pulls from it directly.